In the Verification Portal, where companies apply to Anthropic's programs, a software vendor appears under the label "platform" or "partner". A company that uses Claude in the vendor's product reaches the portal through a link that the vendor supplies, and there it applies for zero data retention or Enterprise Frontier Safeguards (in beta). The application is meant for established organizations that Anthropic can verify from public records. Anthropic reviews every submission, and that review can take several weeks.